**Outcomes & Impact section**

Outcomes & Impact is the data-driven section of an impact report written by Claude. It shows participant results in tables and charts. Claude identifies the strongest metrics in the uploaded program data and presents them visually. The section includes three types of comparison: before/after results, year-over-year growth, and achievement against goals. For a tutoring nonprofit that uploads pre/post test scores, this is where students' academic growth is charted.